**Acceptance test plan: Claude Tag read-only mode**

*Preconditions.* A Claude Enterprise organization, since no other kind can use the Claude Tag API. The API is in beta and takes the beta header `experimental-claude-tag-2026-10-21`. Read-only mode, which limits manual changes in claude.ai and Slack, is on. Testers act by hand.

| ID | Action | Expected |
| --- | --- | --- |
| S1 | Toggle `enabled` on a workspace | Refused |
| S2 | Edit `guest_policy` on the Slack defaults (Claude Tag's **Slack** page in claude.ai) | Refused |
| S3 | Edit `reply_mode` on a channel | Allowed |
| C1 | Remove an ordinary channel from Claude Tag | Refused |
| C2 | Remove a channel that has a setting that stops the API from removing it | Not refused |
| C3 | Delete a scratch channel in Slack | Allowed; the channel also leaves Claude Tag |
| W1 | Disconnect a workspace or Enterprise Grid in claude.ai | Refused |
| B1 | Detach the on-call Bundle from a channel | Allowed |
| B2 | Delete a channel's own Bundle | Allowed |
| B3 | Turn a normal Bundle into the on-call Bundle, or back | Refused |

*Notes.* S1 and S2 give the same result on channels, group direct messages, workspaces, and the Slack defaults. B1 and B2 sample a wider rule: those two kinds of Bundle can be attached, detached, and deleted wherever they're attached.

*Not to be run on a live workspace.* Uninstalling Claude's Slack app is allowed, and it can disconnect the workspace and delete the workspace's data.

*Observe only.* A Slack Connect channel is one shared with another organization. Adding Claude to one can set it up even where Claude is off, if Claude can't confirm that a full member of your organization added it. Such a channel stores `restrict` as its guest policy, so that value on a newly listed shared channel is not a defect.